**Q: I turned off a model in our contractors' policy, yet one contractor who also belongs to the engineering group can still use it. I thought turning a model off in any policy blocked it. What happened?**

Model restrictions don't add up across policies. When the Enterprise Admin Console for Claude Desktop 3P combines a user's per-group permission policies, the model list and **Disabled models** count as a single setting. If a higher-ranked policy sets either one, the user can get a model that a lower-ranked policy leaves out or turns off. Your engineering policy probably ranks higher and sets one of the two. The organization-wide **Disabled models** list applies in every case, so put a model there if nobody should use it.